**I'm porting a script that retrieves Message Batch results from Claude Platform on AWS to Google Cloud (Anthropic managed). Where does the workspace ID go on each one?**

The two examples put it in different places. On Claude Platform on AWS, the workspace is sent as a request header:

```bash
-H "anthropic-workspace-id: $ANTHROPIC_AWS_WORKSPACE_ID"
```

On Google Cloud (Anthropic managed), the example sends no such header. Both the project and the workspace are segments of the URL path, ahead of `/invoke/`:

```
https://claude.googleapis.com/v1/projects/$ANTHROPIC_GOOGLE_CLOUD_PROJECT/locations/global/workspaces/$ANTHROPIC_GOOGLE_CLOUD_WORKSPACE_ID/invoke/v1/messages/batches/$MESSAGE_BATCH_ID/results
```

For the port, build the URL from your project and workspace IDs. Authentication changes too: the AWS example signs with AWS SigV4, and the Google Cloud example sends a bearer token from `gcloud auth application-default print-access-token`.